**What is the VillageSQL Skills plugin in the Claude marketplace for?**

VillageSQL Skills is a plugin in the Claude marketplace, listed under the slug vsql-extension-builder, that gives Claude skills for working with VillageSQL. VillageSQL is MySQL with extensions. The listing names two jobs for the plugin: building extensions end-to-end, which includes porting PostgreSQL extensions to MySQL, and installing VillageSQL Server. It therefore serves a developer who wants to write a new extension, one who wants to bring a PostgreSQL extension across to MySQL, and one who first needs the server installed.